No summary comes back when a museum exhibit-planning tool tries to condense a long curatorial discussion. Its developer guessed the recap would be a few paragraphs and set `max_tokens` to 1000, with thinking turned on.

The budget is the likely cause. On an on-demand compaction request (Claude API beta, header `compact-2026-09-04`, parameter `"compaction": {"type": "summarize"}`), `max_tokens` limits the entire call. Any thinking before the summary counts against it, and a call that reaches the limit yields no summary. Anthropic's example request uses 16000 to leave room for a long one.

Claude Opus 5.6 (`claude-opus-5-6`) writes long summaries, so `max_tokens` should be 16,000 or more on that model. At the `xhigh` or `max` effort level, the value should be at least 64,000 and the response should be streamed.